Short prompts explain why most Claude Haiku 4.5 requests missed the cache in Anthropic's October 2026 Claude Managed Agents test. The 80% that went uncached all had prompts of roughly 4,100 tokens or fewer, and that model needs 4,096 tokens before prompt caching applies. Claude Haiku 5.5 sets the same threshold at 512 tokens, one eighth as long. This per-model threshold is called the minimum cacheable prompt length.